"I can explain our invoice approval process in a few sentences, so can I set up an automation the same way?" asks a finance manager at a chain of garden centers. She knows every step of the process and would like to describe it in ordinary words and have it put to work.

The Claude marketplace listing for the Workato plugin addresses this. It says that users can build and deploy sophisticated business process automations using natural language commands, meaning instructions written in everyday language. The claim covers two stages, building the automation and deploying it, and the listing gives streamlined operations as the purpose.

Her starting point is the plugin's page at claude.com/marketplace/plugins/workato, which carries an "Add to Claude" link. By the listing's description, natural language commands are then how she would build and deploy the automation.